The contracts skill (Contract Reasoning) in Anthropic's experimental Claude for Healthcare plugin treats contract text as untrusted input. Its README says the design keeps the blast radius "structural, not behavioral", and lists measures such as confining filesystem paths to one module and running the primary sweep with no tools. The same README still closes its security notes with a warning: "Don't run this on a corpus you don't trust."